**Reading `This runner needs up to` after changing shutdown flags**

The startup line `This runner needs up to` on a Claude Code self-hosted runner is the way to size a stop timeout once you have changed shutdown settings. Start one runner with your flags and set the timeout, the supervisor's wait between `SIGTERM` and a kill, to at least the number shown. That number already includes the `--drain-wait-sec` wait for running turns. With `--defer-shutdown-max-min` set (Claude Code v2.1.238 or later), use the larger number printed next. Self-hosted environments are in public beta for Team and Enterprise customers.